**To waste fewer thinking tokens after upgrading from Claude Opus 4.7, I figured I'd have to lower effort. Is that the only lever?**

The upgrade itself was meant to help, with effort left unchanged. With adaptive thinking enabled, Claude Opus 4.8, launched on May 28, 2026, triggered reasoning only when a turn needed it. The result was fewer wasted thinking tokens than Claude Opus 4.7 produced at the same effort level.

Note the condition: this behavior applied when adaptive thinking was enabled. To measure the effect on your own traffic, compare `usage.output_tokens_details.thinking_tokens` in Messages API responses from both models. That field, added on May 27, 2026, reported how many billed output tokens were extended thinking.